A data analyst named Kofi closed his terminal before copying the snippet Claude Code had printed when its automatic edit of his Zed keybindings failed. He remembers that it involved Shift+Enter, and he doesn't want to guess at the escape characters.

The snippet comes from Claude Code's `/terminal-setup` command. When the command can't finish updating Zed's `keymap.json`, it leaves the file unchanged and asks you to add this keybinding block yourself:

```json
{ "context": "Terminal", "bindings": { "shift-enter": ["terminal::SendText", "\u001b\r"] } }
```

The block's context is `Terminal`, and it binds `shift-enter` to `terminal::SendText` with the string `"\u001b\r"`. It belongs in the keymap array, which is the top-level array of `keymap.json`. Kofi adds it there as one more element next to his existing keybinding blocks and types the string exactly as shown.